Connecting governed iManage content to Claude securely is the job that the Claude marketplace assigns to the iManage Work Connector for MCP. That description of the connector comes from its own listing, which appears under the name iManage Work with the tagline "Governed knowledge. AI ready." The address of the page is claude.com/marketplace/plugins/imanage.